# How openshell-policy collects evidence of network use

The openshell-policy reference, at `managed-agents/self-hosted-sandboxes/openshell-policy` in the anthropics/claude-quickstarts repository, runs the tools of Claude Managed Agents sessions in NVIDIA OpenShell sandboxes and needs a trustworthy record of which network rules those sessions used. The record starts with the supervisor of each sandbox, which streams its decisions to the OpenShell gateway as OCSF events written in a one-line shorthand:

```
NET:OPEN [INFO] ALLOWED /usr/bin/curl(58) -> example.com:443 [policy:curl_example_com_get engine:opa]
HTTP:GET [INFO] ALLOWED GET http://example.com/ [policy:curl_example_com_get engine:l7]
```

The collector is the command `agentpolicy collect-audit`. It follows the gateway's `WatchSandbox` stream for each sandbox carrying the label `app=openshell-policy`. Allowed decisions are kept, tagged in OCSF's `unmapped` object with the session and the profile (the kind of agent), and appended to `state/ocsf/<profile>/<session>-gateway.jsonl`. A resume cursor is saved per stream, which lets a restarted collector pick up where it left off.

Two properties follow from this arrangement. The collector runs beside the sandboxes and never inside them, so an agent has no way to rewrite collected records, and no file must be copied out before a sandbox stops. Each event also arrives as a separate gRPC message. If an agent plants a newline in a path, the newline remains within a single event and that event fails the parse; it cannot begin a forged one. A collector that read the supervisor's stderr line by line would lack this protection.

A second route exists for setups in which the supervisor writes OCSF JSON files (`/var/log/openshell-ocsf.*.log`, with `ocsf_json_enabled`). There, `agentpolicy ingest-ocsf` stores the records the same way and removes duplicates by `metadata.uid`. The supervisor writes no such files under OpenShell 0.1.2's docker driver, so the collector is the source in that case.